**Any gotchas before I add Anthropic's code execution tool to an agent that already has a custom REPL? We're on `claude-opus-5-6`.**

Plan for two. When code execution is offered next to a client-side tool that also runs code, Claude models that support the tool, `claude-opus-5-6` among them, can sometimes call the wrong tool for a job. They can also act as though the two environments share state, which they don't: code execution runs in Anthropic's sandboxed container, and your REPL runs wherever you host it. The remedy for both is system prompt instructions that spell out the difference. State that files, variables and state don't carry over, say which tool suits which kind of task, and ask for outputs to be passed along explicitly.